# Code review: the HTTP listener of a Claude Code webhook channel

The code under review is a TypeScript channel for Claude Code, run on Bun. A channel (research preview) is an MCP server that pushes events into a session. The author's constructor is correct: it sets `capabilities: { experimental: { 'claude/channel': {} } }`, the key that marks the server as a channel, and then calls `await mcp.connect(new StdioServerTransport())`. The listener needs more work.

```ts
Bun.serve({
  port: 8788,
  hostname: '127.0.0.1',
  async fetch(req) {
    const body = await req.text()
    await mcp.notification({
      method: 'notifications/claude/channel',
      params: { content: body },
    })
    return new Response('ok')
  },
})
```

**Keep the binding.** The hostname `127.0.0.1` blocks other machines. Port 8788 is fine, and any open port works.

**Refuse local web pages.** A web page on the same machine can still reach this port. Browsers put an `Origin` header on a POST or a cross-site read, and DNS rebinding leaves a `Host` that isn't local. Return 403 in either case.

**Refuse other methods.** Anything that isn't a POST should get a 405.

**Add context with `meta`.** The `content` value becomes the body of the `<channel>` tag that Claude sees, and each `meta` key becomes an attribute on that tag, as in `<channel path="/" method="POST">`.

The revised handler:

```ts
async fetch(req) {
  const local = /^(localhost|127\.0\.0\.1)(:\d+)?$/i.test(req.headers.get('host') ?? '')
  if (!local || req.headers.has('origin')) return new Response('forbidden', { status: 403 })
  if (req.method !== 'POST') return new Response('POST only', { status: 405 })
  const body = await req.text()
  await mcp.notification({
    method: 'notifications/claude/channel',
    params: {
      content: body,
      meta: { path: new URL(req.url).pathname, method: req.method },
    },
  })
  return new Response('ok')
},
```